# Troubleshooting MCP `elicitation/create` parameters

These entries cover mistakes in the parameters that a Model Context Protocol (MCP) server sends when it elicits information from the user through the client. They apply to specification version 2026-07-28.

## URL parameters lack `mode`

Form parameters may omit `mode`, and that habit does not carry over to URL elicitation. `ElicitRequestURLParams` requires `mode: "url"`, along with a `url` for the user to navigate to and a `message` that explains why the interaction is needed. An object with only `url` and `message` does not match the type. A complete version, which asks for sensitive data, looks like this:

```json
{
  "mode": "url",
  "url": "https://mcp.example.com/ui/set_api_key",
  "message": "Please provide your API key to continue."
}
```

## A string field has an unsupported `format`

In a form's `requestedSchema`, a `StringSchema` property such as `{"type": "string", "format": "hostname"}` falls outside the type. The `format` field is limited to `"uri"`, `"email"`, `"date"` and `"date-time"`. Pick one of the four, or drop the field, since it is optional.

## Option labels depend on `enumNames`

A property with `type: "string"`, an `enum` array of strings and `enumNames` is a `LegacyTitledEnumSchema`. In that interface, `type` and `enum` are required, while `enumNames`, `title`, `description` and `default` are optional. The `enumNames` array supplies display names for the enum values, but JSON Schema 2020-12 does not treat it as standard. The whole interface is slated for removal in a future version. Switch to `TitledSingleSelectEnumSchema`, which puts each option in a `oneOf` array as an object with `const` and `title`.